Where a deferred tool is declared in a Claude API conversation depends on when the application learns of it. If it is known at the first request, it goes in `tools` as a deferred entry and is shown later by reference. If it arrives mid-conversation, it can be defined by value in an appended system message under the `inline-tools-2026-09-15` beta and still be deferred, with the flag placed inside the `tool_addition` block's `definition`. In both cases the flag is `defer_loading: true`.